**All I know about a colleague is their email address. Must I download the whole member list to find their user ID?**

You can skip that. The Claude API's beta List Users endpoint, `GET /v1/organizations/users`, has an optional `email` query parameter that filters the organization's members by user email. The value must be in email format, so send a complete address and not just a name.

```bash
curl "https://api.anthropic.com/v1/organizations/users?email=user@example.com" \
    -H 'anthropic-version: 2026-10-21' \
    -H "Authorization: Bearer $ANTHROPIC_API_KEY"
```

The response keeps the usual list shape, with users in the `data` array. Each user object there includes the `id` you are after, along with `name`, `role` and `added_at`.